**I left a workflow run paused at the budget, figuring it would wait indefinitely. It ended with a timeout, and my dashboard still shows it as paused. What happened?**

Two behaviors of Claude Managed Agents (beta) explain this. A dynamic workflow run has a lifetime, 24 hours by default, and a pause might not stop that lifetime from passing. A run that stays paused can therefore end with `result.error.type: "timeout_error"`.

The dashboard is likely waiting for a resume event that never comes. A run that ends while paused gets `workflow_run.status_ended` with no `status_running` before it. Treat the run's end as the end of its pause too, and clear the paused state on `status_ended`.